**Ranking of Claude Code managed settings sources**

The managed source ranking is the order in which Claude Code checks an organization's policy sources, highest priority first:

1. Remote settings, delivered from claude.ai as server-managed settings or by a Claude apps gateway
2. MDM or OS-level policies: the macOS plist or the HKLM registry key
3. Managed settings files: `managed-settings.d/*.json` and `managed-settings.json` merged together
4. The HKCU registry

Both values of `managedSourcesBehavior`, `"first-wins"` and `"merge"`, use this order.